**My HTTP library retries every 5xx automatically, which I've always considered safe. One Compliance API call keeps failing with 500 on each attempt. Why doesn't retrying fix it?**

Some 500s aren't transient. When a failure is deterministic, the Compliance API marks the 500 with this response header:

```http
x-should-retry: false
```

Such a request fails identically however many times you send it. The Anthropic SDK honors the header automatically, so SDK users have nothing to add. A generic HTTP retry library that retries on every 5xx needs a rule from you: suppress the retry when `x-should-retry` is `false`. Check the headers of your failing call to see whether this is the case you've hit.